A minority investor's attorney plans to sue the directors of a company incorporated in Delaware, but the case will be heard in a Texas court. She assumes the chart of what to prove should follow the court's home state. The claim-chart skill in the litigation-legal plugin of Anthropic's claude-for-legal GitHub repository points the other way.

For breach of fiduciary duty, the skill's baseline from the Restatement and common law has three elements: fiduciary duty, breach and damages. It calls Delaware's law "the most-developed body of fiduciary-duty law" and names *Aronson v. Lewis*, *Cede & Co. v. Technicolor* and *In re Trados*. It tells Claude to default to the Delaware formulation for any matter involving a Delaware entity, regardless of forum. The company's Delaware status, not the Texas courtroom, sets the default in her chart, and she still confirms the element list before any evidence is mapped.